**Rejecting a bad `tools/call` argument through `result` instead of `error`**

To reject an invalid tool argument while still explaining the problem, a Model Context Protocol (MCP) server can return a JSON-RPC `result` rather than an `error`, put the message in `content`, and set the `isError` flag:

```typescript
"result": {
  "content": [
    {
      "type": "text",
      "text": "Dates must be in the future. Current date is 08/08/2025"
    }
  ],
  "isError": true
}
```

A response of this kind to `tools/call` is called a Tool Execution Error, and using it for input validation failures is the "after" pattern shown in SEP-1303. That proposal dates from 2025-08-05 and has Final status, with any later changes recorded in the current MCP specification and its changelog.